**`anthropic>=0.118.0` for Claude Managed Agents features**

Version 0.118.0 of the `anthropic` package, the Anthropic Python SDK, is the minimum for three Claude Managed Agents calls: `initial_events` on `sessions.create`, `event_deltas` on thread streams, and `model.effort` on agents. All three also use the `managed-agents-2026-04-01` beta header. The Claude Cookbook notebook on watching subagents live installs a newer release, which satisfies that minimum:

```
%pip install -qU "anthropic>=2.0.0" python-dotenv
```